**Why Claude stopped: is that nested inside `content` somewhere? I need it to drive a loop with tools.**

It isn't nested. `stop_reason` is a top-level field of the Claude Messages API response, and it is the field to check in a tool-use loop, where your code runs a tool Claude asked for and sends the result back in a new request. After capturing a non-streaming cURL response in the shell variable `response`, read it with `jq`:

```bash
stop_reason=$(echo "$response" | jq -r '.stop_reason')
```

The path is simply `.stop_reason`, with no array index. The `-r` flag strips the JSON quotes, which leaves a plain string for your script to compare on each pass.